**If I never set effort, what do I get? Same default on Fable, Opus, Sonnet and Haiku?**

The defaults aren't the same. Effort is the parameter that controls thinking depth, latency, and cost, and on the Claude API its default depends on the model. Claude Fable 5.2 starts at `high`. Claude Opus 5.6, Claude Sonnet 5.6, and Claude Haiku 5.5 each start at `medium`.

This matters when you swap models. A Claude API request that leaves effort unset runs at `medium` on Claude Opus 5.6, and the same request sent to Claude Fable 5.2 runs at `high`. Keep that gap in mind when you compare latency or cost between the two.